`basicdocs-documents` is the part of the Basic Docs plugin for Claude that makes documents from what the person says in the chat. The plugin's marketplace listing names six kinds: an invoice, a receipt, an estimate, a timesheet, a résumé and a cover letter. The result is a PDF made on basicdocs.app, which the person checks and downloads.